**Q: Can formula sanitizing be skipped in a claude-for-legal tabular review?**

No. The Excel Output Spec for the tabular-review skill in Anthropic's corporate-legal plugin says of its formula injection defense, "This is not optional." That defense keeps text taken from documents, tool results or user pastes from being run as a spreadsheet formula, by prefixing it with a single quote. The spec gives Claude this reason: "A spreadsheet your user opens in Excel that triggers a macro or exfiltrates data via DDE is a supply-chain attack on your user." The requirement covers Excel, Sheets and CSV output.